**Is the trailing dot in `ant apply --yes .` just style? A teammate wants to delete it to tidy up our post-merge script.**

Leave it in, because the dot changes what gets applied. It names the project directory, so `ant apply` (the `ant` CLI command that syncs Claude API resources with files in your repository) walks that directory and finds newly added resource files. Without it, the command reconciles only the files that the lockfile, `claude-lock.json`, already tracks. If someone merges a new `environments/staging.yaml`, the bare form skips it.

```bash
ant apply --yes .   # includes newly added resource files
ant apply --yes     # only files the lockfile already tracks
```

Run the first form in CI on your default branch after each merge.